**Reading a score given to a Claude response**

A response that cannot be improved earns a 10. One that is adequate but definitely could be better corresponds to a 4, and lower scores mark poor responses. A 4 therefore signals work left to do rather than an outright bad answer. These values belong to the typical 1-10 scale used by the grader, the component that scores the quality of Claude's answers in step 4 of a prompt evaluation workflow.